CCPA § 1798.145(e) serves as a worked example in the use-case-triage skill of Anthropic's claude-for-legal privacy-legal plugin. The skill explains that an activity "exempt" from the CCPA under that provision because it is GLBA-covered remains subject to GLBA's restrictions, for example § 6802(a)-(c) on sharing nonpublic personal information (NPI). In the skill's words, "the CCPA exemption does not make the activity lawful; it just moves the governing framework to GLBA."